**Q: Anthropic announced the `thinking.display` updates beta on September 1, 2026, so I figure its header ends in 2026-09-01. Correct?**

No, the date in the header differs from the announcement date. The beta header for progress notes from thinking on the Claude API is:

```
thinking-display-updates-2026-08-18
```

In this beta, setting `thinking.display` to `updates` gets you the short progress notes that Claude writes between tool calls, which gives your users something to read while an agent works. The two other betas in the same Claude changelog announcement also have headers with earlier dates: `mid-conversation-output-config-2026-07-01` for per-message effort and `mid-conversation-system-clear-at-2026-08-21` for turn-scoped system messages.